A freelance translator on Claude Pro expects a heavy run of contracts over the last two weeks of December. She keeps hitting her plan's ceiling by mid-afternoon and wonders whether she has to sign up for something to get more room over the holidays.

She doesn't. Anthropic's Holiday 2026 usage promotion makes usage go twice as far on Pro, Max, Ultra, Team and seat-based Enterprise plans. It begins on December 21, 2026 at 11am PT and ends on January 3, 2027 at 4pm PT. The 2x applies by itself for eligible accounts, so she has nothing to switch on. It is a limited-time thank-you, and her planning should account for the end point: from January 3, 2027 at 4pm PT, her usage counts at its usual rate again.